To give readers a framework for thinking about the year ahead, Anthropic set out eight trends that it predicted would define agentic coding in 2026. The company cautioned that these were not certainties about tomorrow and that they reflected what it was seeing with customers at the time. Inspired by Anthropic's work with those customers, the list forms the 2026 Agentic Coding Trends Report.